The `auto` tool permission policy in Claude Managed Agents (beta) treats nothing inside a subagent's thread as the client's intent. In a multiagent session each subagent has its own thread, a context-isolated event stream with its own history. The client posts no messages into that thread. The coordinator agent does send delegation messages there, but those messages don't count as intent, so wording that appears only in a delegated task does not speak for the client.